You cannot tell from a response of the Access Transparency transparency log (beta) whether an organization is out of your key's scope, is nonexistent, or has no log yet; the Compliance API makes these deliberately indistinguishable. All three leave a valid key with no log to read. The same status appears when a valid key asks for a position that is not available, when the key is missing, or when it is some type other than a Compliance Access Key or Console Admin API key. That status is `404`.